A batch sent to Claude's Message Batches API is finished when its `processing_status` reads `"ended"`. Since processing is asynchronous, a TypeScript program finds this out by polling, for example once a minute. Each check is a call to `client.messages.batches.retrieve` in `@anthropic-ai/sdk`, passing the ID of the batch created earlier (`messageBatch.id`).

```typescript
let batch = await client.messages.batches.retrieve(messageBatch.id);
while (batch.processing_status !== "ended") {
  await new Promise((resolve) => setTimeout(resolve, 60_000));
  batch = await client.messages.batches.retrieve(messageBatch.id);
}
console.log("Batch complete!");
```